A fantasy football site posts a weekly recap once its agent is finished. The developer treats any pause as finished, so some recaps are cut short and others end with no explanation.

Claude Managed Agents signals a pause with a `session.status_idle` event, and not every idle ends the turn. In a session with async tools (`async_tools={"type": "enabled"}` at creation), a `stop_reason.type` of `requires_action` means the loop keeps reading. Any other idle ends the turn, as does `session.status_terminated`. When an idle carries `stop_details`, its `type` tells why the turn stopped early, such as a refusal. In Python:

```python
def turn_is_over(event) -> bool:
    if event.type == "session.status_idle":
        if event.stop_details:
            print(f"Stopped early: {event.stop_details.type}")
        return event.stop_reason.type != "requires_action"
    return event.type == "session.status_terminated"
```

Tool calls are answered when their own events arrive, since an idle for a waiting call might never come.